If saving a Claude Managed Agents (beta) agent returns a 400 right after an advisor model was added for mid-turn guidance, compare the two models. The request is refused when the agent outranks its advisor in capability, and also when the advisor sits under the minimum capability bar. Matching capability is not the cause, since equal models are permitted together. To find a combination that works, use the pairs accepted between executor and advisor for the Messages API advisor tool, because Managed Agents pairing validation mirrors that table.